**Working within VoyageAI's 3 RPM limit**

Three requests per minute is the VoyageAI rate limit that the Claude Cookbook guide "Classification with Claude" reports for accounts with no credit card attached. Its retrieval step needs an embedding for each ticket that Claude classifies, so for ease of demonstration the guide embeds a given query once and keeps the vector. Later searches for identical text read the saved vector instead of calling VoyageAI again. In the Python `VectorDB` class, that store starts as an empty dict named `query_cache` and gains an entry on each miss:

```python
# in __init__
self.query_cache = {}

# in search, when the query has not been seen
query_embedding = self.client.embed([query], model="voyage-2").embeddings[0]
self.query_cache[query] = query_embedding
```